A quiz host runs trivia nights through a custom video app. At the start, his app tells everyone which round is active, but a player who arrives ten minutes late sees a blank scoreboard and no round number. The cause is how the Zoom Video SDK command channel works. The command channel lets participants exchange custom data, and the Windows example in the Zoom plugin from Anthropic's knowledge-work-plugins repository warns that commands are not persisted: late joiners won't receive previous commands. The round announcement went out before the latecomer was in the session, so it was never delivered to her, and nothing stores it for later. If the latecomer needs that information, it has to be sent again after she has joined. The example's `SendToUser` method, which sends a command to a single participant, is one way to address her alone.